cold-start-interview is described in the Claude marketplace listing for Litigation Legal as the "House cold-start for the litigation plugin." The interview branches in two ways: by role, which can be in-house, firm associate or solo, and by side, which can be plaintiff, defense or both. It captures risk calibration, landscape and house style.